**anthropics/claude-plugins-community**

The GitHub repository anthropics/claude-plugins-community contains plugins contributed by the community for two products, Claude Cowork and Claude Code. Its README opens with a warning that reads "This repository is deprecated." The same warning states what will happen next: the repository will first be archived and will then be deleted. People who want plugins are pointed to claude.ai/plugins in its place.